Suppose a team points its existing OpenAI SDK code at the Claude API to compare output quality, and it reuses a summarization prompt that went through heavy revision on OpenAI. After that much adjustment, the wording probably fits OpenAI in particular. Anthropic's suggestion for users of its OpenAI SDK compatibility layer is to think about revising such a prompt for Claude, and the guide to follow for that work is called Prompting best practices.